An unattended deployment in Claude Managed Agents still has to be followed somehow, and polling or holding an event stream open are not the only ways to do it. Lifecycle changes to a session, vault, agent, deployment, deployment run, environment or memory store can be reported through webhooks instead. The documentation for this feature sits at the path `/managed-agents/webhooks`.